**No conformance tests or new tooling for the MCP release cycle change**

Adopting the six-month release cycle for the Model Context Protocol (MCP) does not call for protocol conformance tests of its own, and publication can keep running on the release tooling already in place. The test exemption applies to proposals of the Process type. Both points are stated in SEP-3398, the Release Cycle Updates proposal accepted on 2026-10-14, which belongs to that type.